All official Model Context Protocol (MCP) SDKs support creating MCP servers that expose three kinds of things: tools, resources and prompts. The capability does not depend on an SDK's tier, the classification based on feature completeness, protocol support and maintenance commitment. In the 2026-07-28 MCP documentation it applies to the Tier 1 Python SDK, the Tier 2 Java SDK and the Tier 3 PHP SDK alike.